"Our supplier's tool server wants a stored secret plus proof of which agent is calling, and my check never passes." The complaint comes from the builder of a parts-ordering agent for bicycle repair shops, on self-hosted Claude Managed Agents.

The result is expected. `cma-server check-gateway` sends agent tokens, the signed JWTs that name an agent, but it never sends a vault credential, the secret that the server otherwise puts in the `Authorization` header. When a receiver (an MCP server or gateway) requires that credential to list tools, the command fails every time. The way to test such a receiver is to run the agent in a session.

One question stays open after both tests. Neither `check-gateway` nor a session shows that the receiver turns away a vault credential that arrives without an agent token. The supplier, as the receiver's owner, has to confirm that.